**Uncached input and the two waits**

Uncached input tokens on the Claude API add to time to first token (TTFT), the delay before a response begins, on every call that sends them. Trimming the prompt therefore works as a latency lever where the first-token wait is the one that matters. Where the wait is for the whole task, most of the time usually goes to writing output, so a shorter prompt mostly saves cost.